**Q: Don't hard limits on a Claude agent end up killing plenty of legitimate tasks? Is there any data?**

Limits set above normal needs rarely fired in one large test. The Claude Cookbook's Latency Optimization guide, published November 2, 2026, checked three limits against a sweep of 15,172 task runs: 6,893 on Opus 5.5, 2,760 on Sonnet 5.5 and 5,519 on Haiku 5.5. A 60-second timeout would have ended none of them. No task took more than 8 of its 16 allowed calls, and only 1 call, on Haiku 5.5, reached the cap of 16,000 output tokens. The limits therefore cost almost nothing while capping how long any user waits. Those tasks were short and took few calls, so run the same count on your own recorded tasks before choosing values.